A failed verification stops the restart when you replace the certificate authority (CA) of a Claude Enterprise MCP tunnel on Helm, because the commands are chained with `&&`:

```bash
kubectl -n mcp-tunnel get secret mcp-tunnel -o jsonpath='{.data.tls\.crt}' | base64 -d |
  openssl verify -no-CApath -no-CAstore -CAfile ca.crt &&
  kubectl -n mcp-tunnel rollout restart deployment/mcp-tunnel &&
  kubectl -n mcp-tunnel rollout status deployment/mcp-tunnel
```

With your own CA, run this where the new `ca.crt` is. With a CA that setup created, first extract `ca.crt`, replacing any file of that name in the directory, from the `mcp-tunnel` Secret:

```bash
kubectl -n mcp-tunnel get secret mcp-tunnel -o jsonpath='{.data.ca\.crt}' | base64 -d > ca.crt
```